Running the sample prior authorization case omits exactly one connector call, the provider verification lookup through the NPI MCP Connector, and omits it only for the sample provider. Diagnosis code validation via ICD-10 and the CMS Coverage policy search still take place as usual. The skip happens because the sample data pairs member ID `1EG4-TE5-MK72` with demo NPI `1234567890`, which activates demo mode in `prior-auth-review-skill` from Anthropic's GitHub repository anthropics/healthcare.